**Code review: saving a file that Claude created (Rust SDK, Files API)**

The pull request adds a step that fetches a file Claude produced and writes it to disk using the Anthropic Rust SDK. The submitted line, where `remote_name` holds the file's own name, was:

```rust
client.files().download(file_id).await?.save_to(remote_name).await?;
```

**The call chain is right.** Saving takes two awaited steps: `download(file_id)` on `client.files()`, and then `save_to` on the result.

**The destination must change.** `save_to` overwrites whatever is at the path it receives. With the file's own name as the argument, the application no longer decides what gets replaced: if that name matches something already on disk, the existing file is overwritten. The application should pick the path itself:

```rust
let path = "claude-output.bin";
client.files().download(file_id).await?.save_to(path).await?;
```

Even now, a second run replaces `claude-output.bin`, so confirm that this is intended, or have the program choose a different path for each download.

**Drop the header to-do.** The description mentions adding a beta header for file operations later. The Rust SDK's `client.files()` works without one, so that item can be closed.

**For the follow-up work.** The author asked what else is available for managing files. Alongside `upload` and `download`, `client.files()` has three more methods: `list`, `retrieve_metadata` and `delete`. The planned cleanup command can be built on those.